**Comparison: app-release-prep and screenshot-ab-test, and what depends on connecting AppScreens**

AppScreens is a Claude marketplace plugin for making editable App Store and Google Play screenshots out of real app captures. Its listing spans templates, benefit-led copy, visual iteration and localization through to validated exports and approved store uploads. The plugin contains six skills (app-release-prep, appscreens, screenshot-ab-test, screenshot-audit, screenshot-inspiration and screenshot-reference-match) and a connector called Appscreens, which connects to api.appscreens.com.

In the listing, the descriptions of app-release-prep and screenshot-ab-test each mark certain steps with the phrase "with AppScreens connected". The table separates those steps from the others.

| | app-release-prep | screenshot-ab-test |
|---|---|---|
| Purpose | Prepares an App Store or Google Play release around the build | Plans and sets up A/B tests and campaign pages for app store screenshots |
| Steps listed without the condition | Writes a release brief, writes listing copy, plans the screenshot changes | Chooses the one change to test, builds the variant |
| Steps that carry the condition | Previews and applies listing text | Creates an Apple product page optimization test |

The two skills differ in focus. A release is the unit of work for app-release-prep, which handles the brief, the listing copy and the screenshot plan that surround a build. For screenshot-ab-test, the unit is a single change, which becomes the variant, the altered version that the test compares with the original. They also differ in the platform named: app-release-prep is described for both stores, while the product page optimization test mentioned for screenshot-ab-test is Apple's.